Bundle repository lists in Claude Tag aren't a full audit. A Bundle gives Claude GitHub access wherever it is attached in Slack, and its write access list and read-only list omit some access that it can hold, such as to a personal account's repositories. This Python SDK call to the beta Claude Tag API (Claude Enterprise organizations only) returns both lists, so its result is only part of an audit:

```python
client = anthropic.Anthropic()

result = client.beta.organization.claude_tag.bundles.repositories.retrieve(
    "capp_011CZkZjLP1cWxj5EtMmdgbq"
)

for repository in result.repositories:
    print(repository)
```